**Is it true that Claude ignores instructions unless they come through the system role?**

No. On models that support mid-conversation system messages in the Claude Messages API, such as `claude-opus-5-6`, an instruction placed in an ordinary `user` message is still followed. What differs is who the instruction is attributed to. A `user` message counts as the end user speaking, while a `system` message counts as you, the application operator. That distinction decides conflicts: system instructions take precedence. Suppose your app appends a `role: "system"` message saying "reply in English only" and the end user then asks for French. The system instruction has priority. Had your app put the same sentence in a `user` turn, it would have been treated as another request from the end user.